**New errors in Anthropic C# SDK 13.19.0**

Version 13.19.0 of the Anthropic C# SDK (2026-12-09) added these errors:

- `compliance_api_in_use`, for compliance settings updates
- `baa_confirmation_required`, for workspace create and update
- `inference_geo_required`, for messages
- `linked_billing_required`
- `media_download_failed` and `media_processing_failed`

It also added error codes for limits on JSON values and on document text.